Voice mode, Claude's spoken conversation feature, is available on every plan. It is built first for phones, on iOS and Android, and it is also available on the web and in the desktop app. Two things within voice mode depend on the plan: more capable models and tool connections are included only on paid plans.